**Q: Three things I want with Claude thinking: hide the reasoning text, cap output, and give my agent loop an overall target. One setting?**

No, the Claude API has a separate control for each goal.

- **No thinking text in responses:** set `display` inside the `thinking` field to `"omitted"`. The thinking blocks come back empty. This changes only what you see, not what Claude generates or what you're billed.
- **A hard limit on output:** set `max_tokens`. It counts thinking and text together, and in a tool loop each request has its own limit.
- **A target for a whole agent loop:** set a task budget.

The first two look like this on Claude Sonnet 5.5:

```json
{
  "model": "claude-sonnet-5-5",
  "max_tokens": 16000,
  "thinking": {"type": "adaptive", "display": "omitted"}
}
```